**Questions and Answers About the Jentic Plugin for Claude**

*How does Jentic say it differs from other connectors?*
A connector is an add-on that links Claude to an outside service. Jentic's Claude marketplace listing claims that every other connector adds one integration, whereas Jentic adds the ability to find thousands. This is Jentic's own characterization of itself and of other connectors.

*Can Jentic help someone who knows the task but has no API in mind?*
Yes. Finding an API by use case is one of the two uses that the listing names. Its sample request is "I need to send transactional email at scale. Which APIs fit, and how do they price?" That request asks both which APIs suit the task and what they cost.

*Can it help someone choosing among several APIs of the same kind?*
Comparing options is the other named use. The listing illustrates it with "Compare geocoding APIs on rate limits, auth, and free tier." Rate limits are caps on request volume, auth is the method of authentication, and a free tier is a level of use offered without charge.

*Which tools does Jentic provide in Claude?*
There are three:

- `search_apis`
- `load_execution_info`
- `execute`